An open-source contributor is adding a function that needs a time limit, a cap on results and a yes/no option. His first draft passes all three as arguments and returns a pair of values.

The CLAUDE.md of anthropics/anthropic-sdk-rust, Anthropic's Rust SDK, would have him reshape it under the rule "Leave room for the next option." A positional argument is something the call can't do without. A timeout, a limit or a switch is a setter on a builder or on the future, so all three of his options become setters. A `bool` is allowed only as the one argument of a setter named after it, which tells him how to write the yes/no option.

His returned pair also needs a second look, since tuples are ruled out for values that may gain a part.